Thirty sign-in starts and ten code submissions every 10 minutes is what a single client IP address gets from a Claude apps gateway with default settings. The counting is per address rather than per person, and the numbers were chosen with a small team in mind. The allowance of 30 starts comes from `rate_limits.device_authorization`, while the allowance of 10 submitted sign-in codes comes from `rate_limits.device_verify`.